**Reading list for Step 4 of the clinical-trial-protocol skill**

Step 4 of the clinical-trial-protocol skill, in Anthropic's life-sciences repository, has Claude read three documents before writing Sections 8-11 of a protocol. One is the protocol template, with the focus on Sections 8-11. The other two are `waypoints/02_protocol_foundation.md` and `waypoints/03_protocol_intervention.md`, which give the existing context. Claude is asked to attend especially to the study design, endpoints, population and Schedule of Activities.